The reference panel in Binder Gauntlet, Anthropic's miniprotein binder design skill, is a recommended FASTA file of a few sequences, each with its public origin given. Its positives are the natural partner or a known binder, cut from a deposited complex. Its negatives are a shuffled positive, one or two unrelated well-folded proteins of similar size, and one or two format-matched binders of other targets. Two additions are optional and support specificity and cross-reactivity checks: the target's closest human paralogue, and the mouse or cynomolgus orthologue.